Claude Enterprise surveys, the short questionnaires shown in Claude Cowork or chat, support consumption management in three ways. They check the value behind high spend: when a group is often at its limit, ask what it uses Claude for before raising or lowering the cap. They fill in ROI numbers, because answers about time saved can serve as value-per-run estimates in the Skills ROI analysis, which weighs a skill's value per run against its cost per use. They also find friction, which often points to a connector, skill or model setting to change.